**"Invalid field" on `start_time` and `type`**

`start_time` and `type` both appear among the common field errors in the REST API common-errors reference of the partner-built Zoom plugin for Claude. For `start_time`, an "Invalid field" error from Zoom means the format is wrong, and the fix is to use `yyyy-MM-ddTHH:mm:ssZ`. For `type`, the same error means an invalid meeting type, and the fix is to use 1, 2, 3, or 8.